**Q: What should my schema look like if I want Claude to give me both nodes and edges? And how do I stop it from making up its own entity categories?**

The Claude Cookbook guide "Knowledge graph construction with Claude" defines three Pydantic models in Python:

```python
from typing import Literal
from pydantic import BaseModel

EntityType = Literal["PERSON", "ORGANIZATION", "LOCATION", "EVENT", "ARTIFACT"]

class Entity(BaseModel):
    name: str
    type: EntityType
    description: str

class Relation(BaseModel):
    source: str
    predicate: str
    target: str

class ExtractedGraph(BaseModel):
    entities: list[Entity]
    relations: list[Relation]
```

`Entity` describes a node, `Relation` describes an edge, and `ExtractedGraph` holds lists of both. The `Literal` restricts `type` to five values. Passing `ExtractedGraph` as `output_format` to `client.messages.parse()` in the Anthropic Python SDK uses structured outputs, which guarantee that the response validates against the schema, including that restriction.